**`/status` in Claude Code looks clean: no `HIPAA` under `Organization configuration`, no web fetch complaint under `Organization policy`. WebFetch is still gone. What else switches it off?**

Two things are left to check. One is a permission rule: look through your settings files for `WebFetch` listed under `deny`. The other is the variable `CLAUDE_CODE_DISABLE_WEB_FETCH` set to `1`.

The repair differs for each. Deleting the deny rule brings WebFetch back. For the variable, unset it and then begin a new session. Should the deny rule turn out to live in managed settings, the settings your organization controls, ask your administrator to take it out.